**Sticky sessions solve the MCP scaling problem, don't they? Why change the protocol at all?**

They were a workaround with costs of their own. SEP-2575, the Model Context Protocol (MCP) proposal created on 2025-06-18, described sticky sessions, which bind a client to a specific server, as an example of the complex and fragile solutions that stateful MCP forced on operators. It named three drawbacks. Infrastructure gets more complicated, load can end up unevenly distributed across servers, and scaling the service horizontally becomes non-trivial. Operators needed stickiness because a simple stateless load balancer would route requests to backends without the client's session state. SEP-2575 addressed that cause by proposing stateless MCP as the default.